A knitting-pattern marketplace lets its editors pick a Claude model from a dropdown when they launch the pattern-checking agent. The developer filled that dropdown from memory and wants it to offer only choices that work.

Claude Managed Agents (beta) supports these model IDs:

- Fable: `claude-fable-5-2`, `claude-fable-5-1`, `claude-fable-5`
- Mythos: `claude-mythos-5-2`, `claude-mythos-5-1`, `claude-mythos-5`, `claude-mythos-preview`
- Opus: `claude-opus-5-6`, `claude-opus-5-5`, `claude-opus-5`, `claude-opus-4-8`, `claude-opus-4-7`, `claude-opus-4-6`, `claude-opus-4-5-20251101`
- Sonnet: `claude-sonnet-5-6`, `claude-sonnet-5-5`, `claude-sonnet-5`, `claude-sonnet-4-6`
- Haiku: `claude-haiku-5-5`, `claude-haiku-4-5-20251001`

She replaces her remembered entries with these twenty strings, copied exactly. Two of them end in a date, `claude-opus-4-5-20251101` and `claude-haiku-4-5-20251001`, and she keeps those suffixes. Any dropdown entry that is absent from the list gets removed.